Retries in a wine-pairing chatbot fail in an odd pattern. The first attempt goes to Claude Opus 4.8. When it needs a retry, the code copies the request, swaps in a model from before the Claude 4.6 generation, and sends it again. Every one of those copies comes back with a 400 error.

The copied request still contains `inference_geo`, the Messages API parameter that selects where inference runs (`"us"` or `"global"`). Only Claude 4.6 and later models support it. Older models don't ignore the field: a request that includes it is rejected with a 400 error.

There are two ways out. The retry code can remove `inference_geo` before calling the older model, or it can fall back to a supported model such as Claude Sonnet 4.6. Calls to the older model are billed at standard pricing, with no 1.1x US-only multiplier.